**Q: Am I right that family-specific logic stays out of `src/lib/internal/toolsets/core.ts` in Anthropic's TypeScript SDK?**

Yes. REVIEW.md in anthropic-sdk-typescript names two things that reviewers report as Important when they appear in `src/lib/internal/toolsets/core.ts`. One is a branch on a single toolset family, and the other is an option that only one family reads. According to the file, such code belongs in the family's own class or options type. The rule sits under "This repository's own rules", the part of REVIEW.md that covers the repository's hand-written code.